Workflow-based agent organization gives a Claude Code plugin one agent for each stage of a workflow. It is described in `component-patterns.md`, a reference in the plugin-structure skill of the plugin-dev plugin, which recommends it for sequential workflows, stage-specific expertise and pipeline automation. The example agents cover the planning, coding, testing and deployment phases:

```
agents/planning-agent.md
agents/implementation-agent.md
agents/testing-agent.md
agents/deployment-agent.md
```